Study Design is a protocol section of about 150 lines in the clinical-trial-protocol skill, a Claude Code skill in Anthropic's anthropics/healthcare repository that drafts preliminary protocols for medical devices or drugs. Claude is told to write it in four subsections: 4.1 Overall Design, 4.2 Scientific Rationale for Study Design, 4.3 Justification for Dose, and 4.4 End of Study Definition. The instructions appear in the skill's Step 2 file, `02-protocol-foundation.md`.